**Q: Cookbook routing example: how are the routes defined and called?**

In the Python routing example of the Claude Cookbook recipe "Basic workflows" (December 19, 2024), the routes are a plain dictionary named `support_routes`. It has four lowercase keys, `"billing"`, `"technical"`, `"account"` and `"product"`, and each value is a specialized prompt string for that team. The recipe's own function, `route(input: str, routes: dict[str, str]) -> str`, picks a key and answers with the matching prompt. A loop calls it once per ticket. This is the loop with its extra print lines removed:

```python
for i, ticket in enumerate(tickets, 1):
    response = route(ticket, support_routes)
    print(response)
```

Lowercase keys match how `route` works, since it applies `.strip().lower()` to the model's selection before the dictionary lookup. The code is a concept demo, not production code.